Stopping a session's work item wipes that session's local memory folders from a self-hosted Claude Managed Agents (beta) sandbox, yet no memory is lost from the memory store. The same cleanup follows when the session ends, when it sits idle for the worker's idle limit, or when you stop the worker gracefully. What gets removed are copies that the worker set up at the moment it claimed the session, one per attached store, at `/mnt/memory/<store>/`.